# Exercise: find the faults in a request design for Claude Fable 5.2

**Problem.** A developer proposes these settings for a Messages API call that drafts a long report with `claude-fable-5-2`. Which ones must change?

```text
thinking:        {type: "enabled", budget_tokens: N}
tool choice:     {type: "any"}
temperature:     set by the caller
last message:    assistant text that begins the report
input size:      about 400k tokens
expected output: about 200k tokens
```

**Answers.**

*Thinking: change it.* Manual extended thinking returns a 400 error on Claude Fable 5.2, and so does `thinking: {type: "disabled"}`. Adaptive thinking is always on, which means the model decides when and how much to think. The developer's control over depth is the effort parameter, with five levels and a default of `high`.

*Tool choice: change it.* `{type: "any"}` forces a tool call and is rejected with a 400 error, as is `{type: "tool", name: "..."}`. Claude Fable 5.2 accepts `{type: "auto"}` (the default) and `{type: "none"}`.

*Temperature: remove it.* Leave out `temperature`, `top_p`, and `top_k`, because certain values return a 400 error.

*Last message: remove it.* Starting the assistant's turn for it is called prefill, and it returns a 400 error. Describe the desired opening in the system prompt instead.

*Input size: keep it.* The default context window is 1M tokens, well above 400k.

*Expected output: rethink it.* One request produces up to 128k output tokens, so a 200k-token report needs more than one request.

The same answers hold for `claude-mythos-5-2`.